**What can I narrow the Compliance API Activity Feed by? I mainly want a date range, but `created_at=2026-04-01` doesn't feel right.**

A time window is expressed with dotted sub-parameters on `created_at`: `created_at.gte`, `created_at.gt`, `created_at.lte`, and `created_at.lt`. This request keeps only activities at or after a given moment:

```bash
curl --fail-with-body -sS -G \
  "https://api.anthropic.com/v1/compliance/activities" \
  --data-urlencode "created_at.gte=2026-04-01T00:00:00Z" \
  -H "x-api-key: $ANTHROPIC_COMPLIANCE_ACCESS_KEY" \
  -H "anthropic-version: 2026-10-21"
```

Besides time, the feed filters by organization, by actor, and by activity type. There are hundreds of distinct activity types, such as `claude_chat_created`. Be aware that filtering by organization with `organization_ids[]` leaves out activities that belong to an account.